Lena writes a batch script that tags museum catalog entries, and she wants thinking switched off on whichever Claude model the script uses. She wonders whether asking for that will fail on a model that has no thinking at all.

The `disabled` key in the Claude Models API's `ThinkingTypes` object settles it. It says whether the model accepts thinking type 'disabled', meaning thinking turned off. The key is false exactly when a request that sends 'disabled' gets a 400 from that model, and it is true on a model that does not support thinking.

A true value has a limit. A request that sends 'disabled' can still be rejected for another reason, such as an effort level the model does not allow with thinking off. Lena checks `disabled` before sending and still handles a rejected request in her script.